**New to this API. How do I create, look up, change and delete an outbound campaign in Zoom Contact Center?**

You use one collection path and one item path. On the collection, GET lists outbound campaigns and POST creates a new one. On the item path, which carries the `{campaignId}`, GET fetches that campaign, PATCH updates it and DELETE deletes it.

```
GET    /contact_center/outbound_campaign/campaigns                listOutboundCampaigns
POST   /contact_center/outbound_campaign/campaigns                createOutboundCampaign
GET    /contact_center/outbound_campaign/campaigns/{campaignId}   getOutboundCampaign
PATCH  /contact_center/outbound_campaign/campaigns/{campaignId}   updateOutboundCampaign
DELETE /contact_center/outbound_campaign/campaigns/{campaignId}   deleteOutboundCampaign
```

The right-hand names are operation IDs as listed in the Contact Center reference of the partner-built Zoom plugin for Claude. Paths are relative to `https://api.zoom.us/v2`.